`vsql-install-server` is a skill in the VillageSQL Skills plugin for Claude that gets a working VillageSQL server (MySQL with extensions) onto the user's machine and proves that it works. It chooses an install path from three options: installer, Docker or source. The skill then starts the server, connects to it, loads a bundled extension and calls one of that extension's functions.